Before @Claude can bring a team's context into incidents, it has to know which tools it can reach and how that team handles oncall. A single setup run in the team's public oncall / monitoring channel establishes both, and any person may start it. The findings are presented for confirmation, then stored in two places: a team section in the oncall memory (the workspace's shared notes) and a short note for the channel itself. Later changes are handled by re-running it. This setup is the `oncall-init` skill in Anthropic's claude-tag-oncall plugin.